**So in Cove's setup, Claude 3.5 Sonnet built the workspace content and Claude 3 Haiku handled the quick suggestions. Do I have that right?**

Yes, that matches the architecture described in the Cove customer case study on claude.com. In Cove's visual AI workspace, Claude 3.5 Sonnet interpreted user input and determined how to respond, edited and manipulated workspace items, and generated new content. When a user started a new project, for example, it analyzed the request and determined the initial cards, content and other visual elements needed. Claude 3 Haiku provided contextual suggestions as users worked and generated low-latency responses for dynamic interface updates. As a user edited a table, Claude 3 Haiku might suggest adding relevant columns or expanding certain points.